# Worked Example: A Meeting With Optional Recordings

The authorization-patterns reference in the partner-built Zoom plugin for Claude (anthropics/knowledge-work-plugins) shows a two-step chain written for `executeWithDegradation`. That sample backend function checks the access token's scopes, meaning its OAuth permissions, before it runs each step.

```javascript
const meetingWithOptionalRecording = [
  {
    name: 'getMeeting',
    required: true,
    requiredScopes: ['meeting:read'],
    execute: async (token) => getMeetingDetails(meetingId, token)
  },
  {
    name: 'getRecordings',
    required: false, // Optional - won't fail chain
    requiredScopes: ['recording:read'],
    execute: async (token, prev) => {
      const meeting = prev.find(r => r.name === 'getMeeting').data;
      return getRecordings(meeting.uuid, token);
    }
  }
];
```

Both objects follow the shape that the function expects: a `name`, a `required` boolean, a `requiredScopes` array and an async `execute` function that receives the token and the previous results.

**Case 1: the token holds `meeting:read` and `recording:read`.** The `getMeeting` step runs and is stored as `{ name, success: true, data: result }`. Next, `getRecordings` searches the previous results for the entry named `getMeeting`, takes its `data`, and passes the meeting's `uuid` to `getRecordings`. The chain ends with two successful entries.

**Case 2: the token holds only `meeting:read`.** The meeting details are fetched as before. Since `getRecordings` is optional, the missing `recording:read` scope causes only that step to be skipped, and the chain still returns.

**Case 3: the token lacks `meeting:read`.** This time the missing scope belongs to a step marked `required: true`, so the whole chain fails with a thrown error:

```javascript
throw new Error(`Missing required scopes for ${op.name}: ${op.requiredScopes.join(', ')}`);
```

For this chain the message reads "Missing required scopes for getMeeting: meeting:read". The recordings step is never reached, even if the token does hold `recording:read`.